Greta, a contract developer, has a written plan for moving a bookstore's catalog to a new data model. The plan has many steps, and she does not want it carried out in one unbroken run with no chance to inspect the work along the way.

The Superpowers plugin for Claude Code provides a slash command for this:

```
/execute-plan
```

The command runs batched implementation plans with review checkpoints. Batched means the plan's work proceeds in groups of steps, and a checkpoint is a point in the run where the work gets reviewed. Greta invokes it the same way as other Superpowers skills, by typing the slash command. It pairs with `/brainstorming`, which Superpowers offers for exploring requirements and design before implementation starts.